**Error: `The block is bound to a different conversation`**

The Claude API returns this error on a model with preserved thinking. It means a thinking block was sent back after the developer changed something it followed or depended on: the system prompt, the tools, or a message before the block. To continue the conversation, drop the invalid thinking blocks. To keep the error from happening, append updates to the conversation instead of editing what has already been sent.